**Q: I tried Anthropic's `token-weather` sample mod in Claude Code and want it permanently. Once it's installed, I can delete the cloned repo, yes?**

Keep the clone where it is. To keep a sample mod (a plugin that changes how Claude Code looks and behaves), add the `claude-code/mods` directory of your `claude-code-playground` clone as a marketplace. Then install the mod from the marketplace named `claude-code-playground-mods`. In a Claude Code session:

```
/plugin install token-weather@claude-code-playground-mods
```

That marketplace points at your local clone, so the mod stops loading if you move or delete the clone. The sample mods are shared as they are, without support, and run with your permissions.